**`caller_pattern`, `pathed_roles` and the assume conditions**

`caller_pattern` and `pathed_roles` are two ARN tests in the trust policy of the transcripts and review roles, defined in the Amazon S3 Terraform setup file for Enterprise Frontier Safeguards (EFS). A caller from Anthropic's AWS account must match the role's own `caller_pattern` (`ArnLike`) and must not match `local.pathed_roles` (`ArnNotLike`). It also needs the right `aws:PrincipalOrgID`, the right `sts:ExternalId` and one of the role's `sts:SourceIdentity` values. A separate Deny, `OnlyNamedRolesMayRemove`, stops anyone outside the named removal callers from assuming the role with its removal identity.